A travel itinerary planner built on Claude Opus 5 has a settings screen with two independent controls: a switch for reasoning and a selector for how hard the model works. Testers report that the C# backend fails with a 400 only when reasoning is off and the selector is at one of its top two positions.

Those controls are not independent on this model. The switch maps to `ThinkingConfigDisabled` in the Anthropic C# SDK, and the selector maps to `OutputConfig.Effort`. Claude Opus 5 accepts `ThinkingConfigDisabled` only at effort `high` or lower, and combining it with `xhigh` or `max` returns a 400. The backend has two valid routes. It can cap effort at `high` whenever thinking is disabled, or, for `xhigh` and `max`, leave thinking on by omitting `Thinking`, which runs adaptive thinking on Claude Opus 5.